Port 443 over HTTPS is what a firewall team can expect for the fixed hosts that Claude Desktop on third-party (3P) contacts, with `downloads.claude.ai` as an example. An entry can state otherwise, which is the case for plugin updates over SSH. There's no need to write rules for individual paths on these hosts, because the perimeter firewall only has to allowlist the HTTPS traffic by hostname, that is, by SNI.